**Length and formatting limits for text above the message box**

Up to 200 characters of organization text, decoded as UTF-8, can be shown above the message box in Claude Desktop on third-party (3P). Only one line counts: the first one on standard output that isn't empty. Text too wide for the message box is cut off with "…" and becomes fully visible on hover, and any markup or link is displayed as plain text. These are the output rules for the status line program that an administrator installs.